Each mock interview in a job-practice app consists of a dozen separate Claude calls. When one session goes badly, the developer sorts trace records by timestamp and guesses which ones belong together.

The Anthropic SDK's OpenTelemetry option `conversation_id` removes the guessing. It links several calls into one conversation by writing the ID to `gen_ai.conversation.id` on the spans, the SDK's trace records. There is no default, so she supplies a value such as `conv_42` for every call in the session.

TypeScript, Java and PHP name it `conversationId`, C# uses `ConversationId`, Go uses `option.WithOpenTelemetryConversationID()`, and Rust uses `.conversation_id()`.

The value deserves care. The SDK exports the ID in both content modes, `metadata_only` as well as `content`, so it leaves the application even when prompts and responses do not. Personal data and secrets must stay out of it.